**Client-side compaction for Claude computer use agents**

Client-side compaction is the do-it-yourself way of summarizing an agent's conversation history that Anthropic describes in its May 13, 2026 computer and browser use article. After each API call, the developer's code checks the total input token count in the response's usage field. When the count crosses a threshold, for example 90% of the context window, the conversation goes to a summarizer model with the compaction prompt as the system prompt. The summary plus a few recent screenshots replaces the message history, and the agent loop continues. It suits models without server-side compaction and developers who want full control.